**How many evaluation runs before believing an improvement?**

More than two may be needed when the evaluation set is small. On 57 tasks, an unchanged Claude Sonnet 5 configuration varied by up to 5 passes between runs. Against that spread, a pair of different prompt edits both looked like wins at 79.8% after two runs apiece, and both dropped when tested three more times, to 74.3% and 73.7%. Anthropic saw this on tau2-bench retail, during searches driven by the Claude API skill's `hillclimb` command.